The accepted values for Claude Tag Bundle instructions aren't the same as those for a Slack channel's or workspace's instructions. Text with no visible character shows the difference. For a channel or workspace, it clears the instructions. For a Bundle, Update Bundle returns `400` for non-empty text of that kind, unless it's identical to what is stored. An empty string is the value to send to clear a Bundle's instructions. The Claude Tag API is in beta and serves Claude Enterprise organizations only.